Fewer tokens to generate usually means a shorter task, and one way to drop a whole category of tokens on the Claude API is to stop the model from thinking. That speed can cost a large share of answer quality, a sharper loss of capability than any other latency lever trades away. The lever is called thinking off. It is available on the Claude models that accept the setting, and the time saving is usual rather than guaranteed.